**Q: My Claude Agent SDK agent tried to write somewhere it shouldn't. I can stop the call, but how do I tell both Claude and the person using my app why?**

Return three fields from a `PreToolUse` hook, which is a callback that the Claude Agent SDK runs before a tool call. Each field has its own job:

- `permissionDecision: 'deny'` stops the tool call.
- `permissionDecisionReason` tells the model why the call was refused.
- `systemMessage` shows the user what happened.

A hook that guards `/etc`, for example, can deny the call, give the model the reason "Writing to /etc is not allowed", and show the user "Remember: system directories like /etc are protected." The two texts go to different audiences, so you can word each one for its reader.